An admin who wants to know who enrolled in which Claude Academy course, what their status is, and when they enrolled, finished, or earned a badge can look this up, with each learner identified by email address or Claude account ID. The same admin can't look up quiz scores, attempts, time spent, or the questions members put to Claude, since neither the on-screen report nor the CSV download contains them. The feature that provides this view is called Org reports.